**Q: Our onboarding playbook is 42 pages and nobody can find anything in it mid-call. Can Claude make it visual somehow?**

Yes. Claude can take a written procedure and turn it into a visual flowchart. You work it out together in conversation: Claude maps the decision points, the alternative paths a case can follow, and how volume is distributed across those paths. The result is a diagram that shows the whole process in one view, so your team can follow it in real time and stop paging through dense text. For an onboarding playbook, you might tell Claude that the paths depend on data quality, integration capability, resources and deployment readiness, and ask to see how customers spread across them.